**Is there a way to receive a Claude Messages API response piece by piece, and what format do the pieces come in?**

Set `"stream": true` when you create the Message. The API then delivers the response incrementally as server-sent events (SSE). Each event has two parts: a named event type and JSON data that goes with it. A single event from a text response looks like this:

```sse
event: content_block_delta
data: {"type": "content_block_delta", "index": 0, "delta": {"type": "text_delta", "text": "Hello"}}
```

The `event:` line gives the name and the `data:` line holds the JSON. A stream opens with a `message_start` event and closes with `message_stop`, with the content block events and `message_delta` events between them.